**Q: In my experience any TLS error means an expired or broken cert. Our Claude Enterprise MCP tunnel proxy printed `tls handshake failed` once overnight, so I'm planning to rotate certificates. Right call?**

Not on that evidence. How often the message appears is what matters. A lone `tls handshake failed` line while the tunnel reconnects is expected and needs no action. The message signals a real fault when it repeats for each request: in that case Anthropic is rejecting the certificate that your proxy presents. If you see that pattern, check four causes: a certificate authority (CA) that isn't active on the tunnel, an underscore in the route name, an expired server certificate, or a certificate of your own that misses a requirement. On a research preview tunnel, this guidance covers release 3.0.0 or later only.